**I spotted "TLS certificate reloaded" in the proxy logs on one of three Docker Compose hosts. Good enough to move on with our Claude Enterprise MCP tunnel CA swap?**

Not yet. When you replace the certificate authority (CA) of a server certificate you supplied, every host has to qualify. Each of your three must meet one of two conditions. The first is a log line, which you look for from the install's deployment directory:

```bash
docker compose logs --since 1h mcp-proxy
```

It must show `TLS certificate reloaded` with a time later than when you copied the new files, so check the timestamp on the host you already saw. The alternative is that you created that host's containers again after the copy. Once all hosts qualify, test the tunnel with a tool call.